**Beta status and example headers of Add Session Resource**

The Claude API's Add Session Resource endpoint, `POST /v1/sessions/{session_id}/resources`, is in beta. Its example requests identify the beta with one header and the API version with another:

```
anthropic-version: 2026-10-21
anthropic-beta: managed-agents-2026-04-01
```

The same pair appears in the examples for api.anthropic.com, for Claude Platform on AWS, and for Google Cloud (Anthropic managed). The endpoint adds a previously uploaded file to a Managed Agents session.